Detecting that a memory (a text document in a memory store) has changed does not require fetching its text. Under `view=basic`, the `anthropic_beta_bedrock_memory` data source in the Anthropic Terraform provider returns `content` as `null`, yet it still fills in two other values regardless of `view`. One is the content's SHA-256 digest, `content_sha256`. The other is the content's length in UTF-8 bytes, a Number called `content_size_bytes`.

```hcl
data "anthropic_beta_bedrock_memory" "check" {
  memory_store_id = "memstore_..."
  memory_id       = "mem_..."
  view            = "basic"
}
```